Rania Greenberg maintains a local tool server for a project-management app, and one of its tools should vanish when a customer's plan doesn't include exports. She wants connected clients to learn that the tool list has changed without building that message herself.

In v2 of the MCP TypeScript SDK (`@modelcontextprotocol/server`), she keeps the handle that the registration call returns. Changing a handle from `registerTool`, `registerResource` or `registerPrompt` sends the matching `list_changed` notification, the message that tells a client a list is different now. For a tool, `disable()`, `enable()`, `update()` and `remove()` each send `notifications/tools/list_changed`.

```typescript
const exportTool = server.registerTool(
  "example_export_data",
  { description: "Export workspace data (export-enabled plans only)" },
  async () => ({ content: [{ type: "text", text: "Export started" }] })
);
exportTool.disable(); // Sends notifications/tools/list_changed
```

Behind `createMcpHandler`, where each request gets its own server instance, changes are published through the handler instead.